**Troubleshooting: Claude Code hooks that seem to be ignored**

These entries cover two Claude Code hook events. `ElicitationResult` runs after a user responds to an elicitation, which is an MCP server's request for input. `PermissionRequest` belongs to the permission flow.

**The `ElicitationResult` hook never ran for a request.** Look for an `Elicitation` hook that matches the same MCP server. When such a hook answers the request itself, Claude Code passes its answer to the server and skips `ElicitationResult` hooks.

**A top-level `"decision": "block"` had no effect.** From v2.1.105 until the fix in v2.1.284, Claude Code ignored a top-level `decision` from both `Elicitation` and `ElicitationResult` hooks. On an affected version, block by exiting with code 2 or by returning `"action": "decline"` inside `hookSpecificOutput`.

**The hook's explanation is not shown.** For `ElicitationResult`, Claude Code throws away `reason`, `systemMessage`, and `continue` from the JSON output. Switching to another `action` does not change that.

**The user declined, yet the server received `accept`.** The user's choice was overwritten by the hook. `ElicitationResult` hooks fire on declines and cancels as well, and the `action` they return replaces the user's. Make the hook confirm that the input's `action` equals `accept` before it returns `accept`.

**An agent hook on `PermissionRequest` does nothing.** An agent hook (`type: "agent"`) spawns an agentic verifier with tool access, and this event does not support it. Claude Code skips the hook, and the permission flow continues unchanged. `PermissionRequest` accepts `command`, `http`, `mcp_tool`, and `prompt` hooks. To allow or deny, return the decision object from a command, HTTP, or MCP tool hook.